# Self-test: operating self-hosted Claude Managed Agents

**1.** Your Claude Console organization already has access to self-hosted Claude Managed Agents. What do you do to use that access, and what would a team without it do?

**2.** Something breaks on an ordinary day with no upgrade under way. What comes first?

**3.** On Kubernetes, Helm reports a conflict on `.spec.replicas` and nothing else. What happened, and what is the fix?

**4.** An upgrade's log says `servers of another release are still running`. Is the database damaged?

**5.** While `helm upgrade` hangs, the log of the database migration repeats `the database ended a migration's wait for {lock}`. Should you end the blocker right away?

## Answers

**1.** Sign in to the Claude Console and switch to the organization that has access. A team without access contacts its Anthropic account team to request it.

**2.** Make sure that you run the latest release. The exception is when you're partway through an upgrade or a rollback.

**3.** Something other than Helm made the last change to the number of replicas. Because no other field is in conflict, repeat the same command with `--force-conflicts`.

**4.** No, the refused migration changed nothing. Repeat the upgrade from the "Stop running work" step and see that all servers stop. After an unclean shutdown, wait 20 seconds, since the server counts as running until then.

**5.** No, let the blocking transaction finish if you can, because ending it discards its uncommitted work. The same holds for `a migration still waits for {lock}`. If you must end it, run `SELECT pg_terminate_backend(<pid>);` using the log line's `pid`, or, when there is none, `pg_blocking_pids(pid)` on the waiting migration's row in `pg_stat_activity`. Rerun `helm upgrade` after the migration's Job finishes or fails.